Up to 1,000 workspaces per organization are available by default on Claude Platform, a number that matters to anyone storing files for many customers. The recommended way to isolate those customers in the Files API is one workspace per tenant, which yields hard isolation between their data. An organization that needs more workspaces asks its account team. Before depending on this layout on Claude Models on Google Cloud (Anthropic managed) or Claude Platform on AWS, review how access works there, because the cloud provider's IAM controls it.